A consultant building pipeline for a cybersecurity client has approved a dozen new companies and several contacts, and she does not want to retype names, websites and job titles. The Common Room plugin's prospect skill has Claude create the approved companies and contacts with the `commonroom_create_object` tool.

In that call, Claude passes `prospectorCompanyId` for a company or `prospectorContactId` for a contact. These IDs come from Common Room's Prospector, and passing them lets name, domain, title and firmographics fill in on the new record. This step covers only records the seller has approved, and it follows the skill's earlier steps of checking for duplicates by domain and checking fit.